**Does removing an old marker lose the cached history in Claude prompt caching?**

It doesn't, provided the next request comes within 5 minutes. A developer building a support chat on the Claude Messages API may worry that moving the breakpoint to the latest message discards what earlier turns cached. Those earlier blocks are still served from the cache, and the read renews how long they live. Repeating the marker on each past message is therefore unnecessary. The marker in question is `cache_control`, the field that sets an explicit cache breakpoint on a content block.